`allowed_hosts` cannot stand in for `allow_package_managers` when a `limited` cloud environment in Claude Managed Agents (beta) specifies `packages`, the field that installs packages before the agent uses the sandbox. With the flag at its default of `false`, the API answers with a 400 error regardless of which registry hosts are listed. This Python SDK request is rejected for that reason:

```python
environment = client.beta.environments.create(
    name="ruby-app",
    config={
        "type": "cloud",
        "packages": {"gem": ["rails:7.1.0"]},
        "networking": {
            "type": "limited",
            "allowed_hosts": ["rubygems.org", "index.rubygems.org"],
        },
    },
)
```